In Anthropic's anthropics/commerce-agents repository, the shopping agent's `planning-goals` skill tells Claude to cut a customer's goal into three to eight steps. The cuts follow the lines the customer will work in, such as a day, a person, a room or a phase, and each step is labeled in the customer's own words. When the customer states a budget, Claude is to split it across the steps in round numbers, show that split, and put the larger shares on the steps that carry the goal.